Sign in with Claude works alongside auto-connect, a feature that lets Team and Enterprise admins connect plugins for everyone in their organization. In its December 16, 2026 beta announcement, Anthropic said that supporting both gives a plugin more reach, because it becomes easier for individuals and for organizations to connect. Sign in with Claude itself lets users sign up or sign in to supported plugins with their Claude account.